**Questions and answers: screening many messages in one Claude API request**

**When does it make sense to send Claude several user messages at once?**
It makes sense when moderation doesn't have to happen in real time. Including multiple messages in one prompt's context, and asking Claude to assess which ones should be moderated, reduces costs in that situation.

**What should the prompt ask Claude to send back?**
The batch prompt in Anthropic's content moderation guide requests only a JSON object that lists the messages containing violations:

```text
{
  "violations": [
    {
      "id": <message id>,
      "categories": [list of violated categories],
      "explanation": <Explanation of why there's a violation>
    }
  ]
}
```

**The format has no field for the comment text. How does the application find it?**
The `id` serves as the link, because it corresponds to the message's position in the batch. In the Python code below, `user_comments` is the list that was submitted and `response_obj` is the decoded JSON reply.

```python
for violation in response_obj["violations"]:
    print(user_comments[violation["id"]])
    print(", ".join(violation["categories"]))
    print(violation["explanation"])
```

An entry with an `id` of 4 refers to `user_comments[4]`, the fifth comment, since the IDs are Python list indexes that start at 0.

**Can the `max_tokens` value from single-message moderation stay the same?**
It might have to go up. `max_tokens` is the parameter of the Claude API call that limits the length of the reply, and a batch can produce a longer response that needs more room.

**Is there an upper bound on that increase?**
There is. Each model has a maximum number of tokens that it can output, so check the figure for the chosen model in the All models table before raising the parameter.